**Q: What's the maximum header size the MCP spec allows for mirrored values? I can't find the number.**

There is no number, and that is deliberate. SEP-2243 (created 2026-02-04, Final), which mirrors Model Context Protocol request fields into HTTP headers on the Streamable HTTP transport, defines no limit on individual header value length, total MCP header size or the number of custom headers. Headers are solely an HTTP concept, and HTTP itself (RFC 9110) does not specify header size limits. The appropriate limit depends on the deployment environment, which only the service operator can determine. Your HTTP infrastructure may still enforce limits of its own. The SEP is a record of the accepted design, so the current MCP specification governs if it differs.